A plugin that a user installs from another marketplace, rather than from the administrator's marketplaces, runs its hooks in Claude Desktop on 3P according to how it was installed. Its hooks run in tasks and chats if it was installed outside **Code**, and in Code sessions if it was installed for Claude Code. In Claude Desktop 20.12914.0 or later, local Code sessions also run the hooks of most plugins installed outside **Code**.